A museum's audio-guide team keeps a runbook of shell commands for cleaning up old agent sessions. A new hire fills it with cURL samples, copied as they are, and asks a colleague to review it before the first run.

The reviewer should check the address in every command. The museum runs self-hosted Claude Managed Agents, so requests belong at its own server. A cURL sample that still contains `https://api.anthropic.com` goes to Anthropic, and it carries the team's credential there.

The fix has two parts. Point the client at the museum's server first, and then replace `https://api.anthropic.com` with `$ANTHROPIC_BASE_URL` in each sample. Searching the runbook for the text `api.anthropic.com` shows any line that was missed. This applies to the samples for archiving and deleting sessions as much as to any other request meant for the self-hosted server.